A backend developer is tired of leaving his coding session to look up his ticket in the browser, copy the name for a new branch, and return later to mark the work finished. His team uses Shortcut, where each piece of his work is a story, and he writes code with Claude Code.

The Shortcut plugin for Claude addresses those three trips. Its marketplace listing says that in Claude Code a developer can pull up the story being worked on, get its suggested branch name, and move it to Done when shipping. He would start by asking Claude for the story, then ask for the suggested branch name before he begins coding. When the change ships, he asks Claude to move the story to Done.